Rosalind writes backend code for a logistics firm and has read several explanations of how an AI application reaches outside tools and files. None of it has stuck, because she learns by typing code and watching it run. She wants a small project where she can see both ends of the connection at once.

The Model Context Protocol (MCP) project in Claude Academy's course "Building with the Claude API" fits this goal. It is a CLI-based chatbot, meaning that users talk to it through a command-line interface, and it lets them interact with a collection of documents. The purpose of the project is to show how MCP clients and servers work together, so Rosalind gets hands-on practice with both sides of the MCP architecture. By the end of setup, she should be able to say what the client does and what the server does.